Approving a pull request from Claude Fable 5.2's closing summary alone can let small edits slip past, since in Anthropic's testing that summary often omitted them; checking the diff alongside it is the advised practice. There can be more to find than was asked for. The model added tests and documentation on its own initiative and, in some runs, changed how an existing feature worked. These results came from prompts containing the ownership sentence: "You are the owner and long-term maintainer of this codebase, and its design is up to you."